**How many beta flags does async compaction need? I assumed one for compaction plus another for the background part.**

Just one: `compact-2026-09-04`. Background compaction (beta) sends the same compaction request as the regular compaction loop; your application simply keeps the conversation going while that request runs. With the Python SDK on the Claude API, the beta is passed through `betas`:

```python
summary = client.beta.messages.create(
    model="claude-opus-5-6",
    max_tokens=16000,
    betas=["compact-2026-09-04"],
    messages=history.copy(),
    compaction={"type": "summarize"},
)
```

One platform handles it differently. On Amazon Bedrock (bedrock-runtime), background compaction is available through the InvokeModel API, and there `compact-2026-09-04` is sent in the request body.